# How to handle an outage with the /draft-response skill

These steps follow the /draft-response skill, part of the customer-support plugin in Anthropic's knowledge-work-plugins repository, for telling a customer about an outage or incident.

**1. Fill in the four labeled fields.** The outage template arranges the core facts like this:

```
**What happened:** [Clear, non-technical explanation]
**Impact:** [How it affects them specifically]
**Status:** [Current status — investigating / identified / fixing / resolved]
**ETA for resolution:** [Specific time if known, or "we'll update every X hours"]
```

If you have no specific resolution time, use the ETA field to promise updates at a fixed interval of hours.

**2. Add a workaround if one applies.** The line is optional and reads "In the meantime, you can [workaround]."

**3. Take personal ownership.** Tell the customer that you are tracking the issue yourself and will update them as soon as there is a resolution, and link the status page for real-time updates.

**4. Apologize for the disruption.** Say what is being done to prevent a recurrence, if that is known.

**5. Decide whether product or engineering needs to hear about it.** The skill names four triggers for that escalation: a critical bug that is blocking the customer's business, a feature gap causing a competitive loss, unique technical requirements beyond standard support, and integration issues that require engineering investigation.

**6. Keep following up while the issue is open.** A critical support issue gets a follow-up every day until it is resolved, and a standard one every 2-3 days. If you asked the customer a question and got no answer, follow up after 2-3 business days.